**`enable_count` in Get Skill Usage**

`enable_count` is the org-wide number of distinct accounts that enabled a skill on the requested day. It covers claude.ai only and is the skill analog of plugin `install_count`. The Claude API returns it from Get Skill Usage (`GET /v1/organizations/analytics/skills`; Claude Enterprise plan, `read:analytics` scope). The field is null in three cases: when enable reporting is not enabled for the organization, when `group_by[]` or `filter[]` scopes the request to `user_id`, `rbac_group_id` or `product`, and in date-range rollup mode (`starting_date`/`ending_date`), because summing across days double-counts members who enable the skill on more than one day.